Text is the only medium a Claude API `search_result` block (a container for citable developer content) can hold. Each entry in its `content` array needs `type` set to `"text"` and a `text` string that is not empty. Images and other media are unsupported there. Several text blocks can share one array:

```json
"content": [
  {"type": "text", "text": "Open Settings > Configuration."},
  {"type": "text", "text": "The default timeout is 30 seconds."}
]
```